**Handling to add before pointing an existing client at Bedrock**

Responding to confirmation requests is something your client must do in the Claude Managed Agents beta on Amazon Bedrock, since a built-in tool call can wait for approval and the session then waits with no time limit. Check whether the client already has this logic before reusing it. It may be absent if the code was first written for the Claude API, where calls from the agent toolset don't wait by default.